**My logs for Compliance API local session calls keep only the status and `error.type`. Is that enough to diagnose 503s afterward?**

It isn't. The local session endpoints, which cover sessions that run on users' machines, return a 503 under four different conditions, and all four have the type `overloaded_error`. Status code and type are normally what you match on in the Compliance API, but this is one of the few cases that needs the message text. Log `error.message` too, and look for these phrases:

- `index is temporarily unavailable`: listings are briefly down.
- `Captured content`: transcript content can't be returned right now.
- `retention overrides`: a retention or data-handling setting couldn't be evaluated yet.
- `tags of one or more sessions`: a session's tags can't be read.

Messages might be reworded over time, so review the matches occasionally.